**Comparing three families of tools in the Riverside connector for Claude**

Riverside, the video and podcast platform, offers a connector in the Claude marketplace. Many of the tools it gives Claude can be sorted by what their names say they touch: the edit itself, its look, or its sound and media.

*Creating and managing edits.* This family covers the edit as a whole. It includes `editing_create_edit_from_recording`, `editing_clone_edit`, `editing_cut_time_ranges`, `editing_apply_verified_edit_plan`, `editing_batch`, `editing_get_revision` and `editing_compare_revisions`.

*Layout, branding and overlays.* A second family concerns appearance. Brand tools come as a pair, `editing_get_brand` and `editing_apply_brand`, and so do the layout tools, `editing_get_layout` and `editing_apply_smart_layout`. On-screen elements are named in `editing_add_lower_third`, `editing_add_text_overlay` and `editing_insert_overlay`; a lower third is a graphic placed in the bottom part of the frame. Captions are represented by `editing_get_captions_presets`.

*Audio and media.* The third family holds `editing_apply_smart_mutes` and `editing_insert_audio` for sound, `editing_insert_media_as_scene` for added media, and three stock tools: `editing_get_stock_media`, `editing_get_stock_music` and `editing_insert_stock_media`.

One naming pattern crosses all three families. Each has at least one `get` tool and at least one `apply` tool: `editing_get_revision` and `editing_apply_verified_edit_plan` in the first, `editing_get_brand` and `editing_apply_brand` in the second, and `editing_get_stock_music` and `editing_apply_smart_mutes` in the third. Names built on `insert` occur in the second and third.